Claude Fable 5.2 shows that a newer Claude model need not be cheaper and better at once. At `high` effort on SWE-bench Pro problems it solved more than Claude Fable 5.1 but cost more per solved task, the same pattern Claude Opus 5 showed against Claude Opus 4.8. On the research benchmark DeepResearch Bench II, Fable 5.2 cost less per task than Fable 5.1 at each effort level and scored lower. Across the coding benchmarks Anthropic measured, no upgrade within a family solved fewer tasks.